**Terminal excluded from screenshots**

"Terminal excluded from screenshots" is a built-in guardrail of computer use in the Claude Code CLI, the macOS feature that lets Claude see the screen and control approved apps. The screenshots Claude receives leave out your terminal window, so Claude never sees it. As a result, prompts displayed on screen in your session can't feed back into the model. The guardrail works with no configuration. Computer use in the CLI needs macOS 14 or later and an interactive session, and it runs on Pro, Max, and Ultra plans and in public beta on Team and Enterprise.